**Our lawyers already jump between several programs all day. What is connecting Litera to Claude supposed to change for them?**

According to Litera's listing in the Claude marketplace, the aim is to remove that jumping for two kinds of work. The connector brings legal-grade document comparison into Claude, so a lawyer can negotiate from an exact redline, the marked-up record of what changed between drafts. It also brings in the firm's own knowledge, so the same lawyer can get answers to client, matter, and financial questions "without switching tools." Those descriptions are Litera's claims about its product. Access is for current Litera customers, and individual capabilities depend on which Litera licenses and products the firm holds.